**What does `inline-tools-2026-09-15` turn on?** *Saw it in a teammate's branch. I thought tool definitions could only live in the top-level `tools` list.*

It is the name of a Claude API beta feature that lets you define a tool inside a message. It belongs with mid-conversation system messages and tool changes, alongside `tool_addition` and `tool_removal`.

The beta matters on models with preserved thinking, such as Claude Fable 5.1, where a `thinking` block's `signature` records the set of `tools`, and changing that set invalidates later reasoning. Without `inline-tools-2026-09-15`, two cases have no natural append-only form: changing a definition under the same tool name, and a connector that re-lists its tools. A rename-and-withdraw form exists but is rarely worth it. The feature is a beta, not generally available.